**Worktree creation and on-demand object fetching**

Worktree creation and reuse in Claude Code changed in version 2.1.309 (October 22, 2026) so that git no longer fetches objects on demand during those steps. The change covered two kinds of repository: ordinary clones, and partial clones where a Bash sandbox is configured. A partial clone of that second kind fetches the objects first, ahead of the worktree step.